**Q: Some of our machines still run a Claude Desktop build older than 18.19841.1. On those, once a conversation hits a thinking-block error through our LLM gateway, every message after it fails. Why just those machines?**

Check whether your gateway rewrites provider errors. On models with preserved thinking, the provider can reject a Claude Desktop on 3P request because of its earlier thinking blocks. In versions earlier than 18.19841.1, if the gateway changes that rejection's status code or replaces its message, each later message in the conversation fails.

Version 18.19841.1 and later can recover from some rewritten `400` and `422` responses, which would explain the difference between machines. Have the gateway forward the provider's status code and error body unchanged, so that the session removes the earlier thinking blocks and retries.